Anthropic's Claude campus programs accept applications from students anywhere in the world, across all of the programs. One caveat applies to the Grad and PhD programs, which may select from a smaller pool of schools during the initial pilot period. To participate, a student must be 18 or older and must hold work authorization in their country of study.